The dependency is installed, the IDE is open, and a developer building a homework-feedback tool for a language school is stuck on the first line. He keeps searching for a constructor that will give him an object for talking to Claude from Java.

In the Anthropic Java SDK (`com.anthropic:anthropic-java`), the default client comes from a static method, `AnthropicOkHttpClient.fromEnv()`. The class lives in the package `com.anthropic.client.okhttp`:

```java
import com.anthropic.client.okhttp.AnthropicOkHttpClient;

var client = AnthropicOkHttpClient.fromEnv();
```

The call takes no arguments because it resolves credentials from the environment: `ANTHROPIC_API_KEY`, or `ANTHROPIC_AUTH_TOKEN`, or an `ant auth login` profile. The resulting `client` is the starting point for the beta Claude Managed Agents calls that his tool needs, including `client.beta().agents().create(...)` to define the feedback agent and `client.beta().sessions().create(...)` to run it.